**Interview questions on Claude API prompt caching, with model answers**

**An agent needs a different `tool_choice` on some calls. Is the cached prefix lost?**
Only partly. Of the three cache tiers, tools and system survive and messages does not. Image and message-content changes have the same reach.

**The agent adds a reminder to one request and removes it on the next. What is wrong, and what is the fix?**
Deleting it rewrites message content that was already sent, which loses the messages cache. Append the reminder as a text block after the `tool_result` blocks in the user message, and leave it there on all later requests.

**Cache diagnostics is on and reports a miss reason. How is it read?**
That feature, opt-in on platforms that have it, compares consecutive requests on the server. On later turns `diagnostics.cache_miss_reason.type` names where they diverged: model, system, tools or message history. If it says `previous_message_not_found` or `unavailable`, no comparison took place.

**Suppose it names tools or system, and the change was deliberate. Can the cache be kept?**
Yes, on models that support it. Tool, system-prompt and `effort` changes can each leave the top-level request and become a system message in `messages[]`, placed after the cached prefix. A strong answer adds that the three are not gated together. System-prompt messages need no beta header, while tool changes need `mid-conversation-tool-changes-2026-07-01` or `inline-tools-2026-09-15`. The `effort` form needs `mid-conversation-output-config-2026-07-01` and exists on Claude Opus 5, 5.5 and 5.6, Claude Sonnet 5.5 and 5.6, Claude Fable 5.1 and 5.2, Claude Mythos 5.1 and 5.2, and Claude Haiku 5.5 (thinking on only).